**Is it allowed to shorten Claude's thinking before the next tool-use request?**

*Long-time API user. I trim history as a habit, and I figured the reasoning in Claude's last reply was mine to cut down before I return a tool's output. Any downside?*

Yes: the request fails. In a tool-use conversation on the Claude API, the `thinking` and `redacted_thinking` blocks in the latest assistant message cannot be modified. If you send them back altered when continuing after a tool call, the API answers with a 400 `invalid_request_error`. Shortening is an alteration, so keep your trimming away from those blocks. Pass the whole assistant message back exactly as you received it, and then append your `tool_result`, the block that carries the tool's output.